**Telling streamed text from streamed tool input**

Code that reads a Claude API stream handles two kinds of incremental content: text, and pieces of the JSON object passed as input to a tool. Each has its own delta type. When the update is a text string, it is a text delta. When the update is a fragment of tool input held in a field named `partial_json`, it is an input JSON delta. These were the two content block delta types given in the evaluation set of the Claude Cookbook's Retrieval Augmented Generation guide, published on July 2, 2024.